**I moved my Claude Opus 5 job to batches to get longer outputs. Is switching APIs all it takes?**

One more step is needed. Claude Opus 5 supports up to 300K output tokens on the Message Batches API only when you send the `output-300k-2026-03-24` beta header. The higher limit is a beta feature, and it depends on both conditions: the batch API and the header.

The synchronous Messages API has a separate limit of 128K output tokens for Claude Opus 5. So a job that needs, say, a 200K-token result belongs on the Message Batches API with that header, while anything up to 128K tokens also fits a regular synchronous call.